The cache read price of Claude Mythos 5.1 is $0.25 / MTok (per million tokens), which equals 2.5% of its $10 base input price. A cache read is input served from the prompt cache, and its percentage varies by model:

- 2.5%: Claude Mythos 5.1, Claude Mythos 5.2, Claude Fable 5.1, Claude Fable 5.2
- 5%: Claude Opus 5.6, Claude Opus 5.5, Claude Sonnet 5.6, Claude Sonnet 5.5
- 10%: other models